**Decision guide: is a Claude Console IP allowlist enough to protect an API key?**

An IP allowlist in the Claude Console, a beta feature from Anthropic, is a list of network addresses from which an organization's API keys may be used. These questions help decide how to use it.

**Is the concern that a leaked key could be used from somewhere else?**
The allowlist addresses this directly. Requests to covered services from any address outside the list are refused, and Anthropic says this makes a leaked key much harder to use. The refusal is described for covered services, so the protection should be understood as applying to those services.

**Is the concern how long a key remains usable?**
The allowlist does not address this. It restricts the place from which a key works and sets no limit on the time. For that reason Anthropic recommends pairing the allowlist with one of two measures: a short key expiration or Workload Identity Federation.

**Are both place and time a concern?**
Anthropic's advice amounts to a combination: the allowlist narrows the addresses, and a short expiration or Workload Identity Federation is added alongside it.

**Does a Claude Enterprise organization have to ask Anthropic to make changes?**
No. Claude Enterprise admins can manage their own IP allowlist the same self-serve way, without going through Anthropic. The feature's beta status applies here too.